The emailed download link for a Claude data export has a short life. It expires 24 hours after it is created, and it may work only once, so the file should be downloaded right away. A user whose link has expired can get a new one by repeating the export process (Settings > Privacy, then "Export data"). The exception is a link emailed because a personal account closed, since that export can't be repeated.